**Q: I've done BLE work before, so I assume every message my device sends to the Claude desktop app has to fit in a single notification under the MTU. Correct?**

That isn't required. In the Hardware Buddy BLE Protocol, everything on the wire is UTF-8 JSON, one object per line, and each line ends with `\n`. Notifications fragment at the MTU boundary (the limit on how much one packet carries), and the Claude desktop app reassembles multi-packet lines on its end, so your device can just send the bytes. The same job falls to your firmware in the other direction: accumulate incoming bytes until you see `\n`, and only then parse the line as JSON.